Looking things up in an Evernote account from Claude is divided among six tools. Notes, notebooks, Spaces, tags and tasks each have a tool named for them: `search_notes`, `search_notebooks`, `search_spaces`, `search_tags` and `search_tasks`. The remaining one, `semantic_search`, is named for searching by meaning. All six appear in the tool list of the Evernote plugin on its Claude marketplace page.